The Claude Enterprise MCP tunnel stack, the set of containers that links private Model Context Protocol (MCP) servers to claude.ai, has two setup paths. Helm deploys it on Kubernetes, and Docker Compose deploys it on a Linux host. Both paths include testing a tool call, so each ends with a tested connector as well as a running tunnel. Either way, the resulting install typically consists of `tunnel-client`, `mcp-proxy` and `setup`, run from Anthropic's published images.